The cold-start interview of Anthropic's product-legal plugin (in the anthropics/claude-for-legal repository) asks who will use the plugin day to day and offers three roles. Role 1 is a lawyer or legal professional: an attorney, a paralegal, or product-legal ops working under attorney oversight. Role 2 is a non-lawyer with attorney access, such as a PM, founder, business lead or marketing ops person who has an in-house or outside attorney to consult. Role 3 is a non-lawyer without regular attorney access, who is handling the work alone.